When the self-hosted Agent Proxy for Claude Code signs in to Google Cloud with a credential file that uses federation or impersonation, leave in place the Token Creator grant that this setup needs, and keep sessions from using the federated principal or source credentials holding it. The proxy's own identity is treated differently. It gets no role able to grant roles or create service account keys, and neither Owner nor Editor. On itself, the orchestrator's service account, and their project, folder, or organization, it also goes without Service Account User and Service Account Token Creator.